Suppose a scheduled deployment in Claude Managed Agents (beta) should stop firing on its cron schedule, while the agent sessions already in progress finish their work and manual runs through the `run` endpoint remain possible. The pause operation gives exactly that behavior. It blocks only future scheduled triggers and marks the cause by setting `paused_reason` to `{"type": "manual"}`. With the Python SDK, pass the deployment's ID:

```python
client.beta.deployments.pause(deployment.id)
```